**Worked example: a sales user with a GREEN NDA**

Suppose a salesperson reviews an inbound mutual NDA with Anthropic's commercial-legal plugin, from the claude-for-legal repository. The plugin's nda-review skill applies the team's attorney-reviewed playbook positions, and the result is GREEN, meaning route to signature.

The GREEN report says that no red flags were identified under the playbook. It lists every playbook check in a table with a pass/fail status and a playbook reference. Its next step is either submission to the standard NDA workflow in the team's CLM (contract lifecycle management system) or sending the NDA to the approver named in the plugin config for signature.

Signature does not follow automatically. The skill directs Claude to read `## Who's using this` in the config first, and in this example the Role is Non-lawyer. The user therefore sees the skill's warning: "This step has legal consequences (countersigning an NDA binds the company). Have you reviewed this with an attorney?" Only an explicit yes opens the gate.

The salesperson answers no, so Claude is to generate a 1-page brief to bring to an attorney. It covers:

- the counterparty
- the NDA direction, mutual or one-way
- the playbook checks that were run
- anything the playbook didn't cover
- what could go wrong if the NDA is signed as-is
- the three things to ask the attorney

If the salesperson has no lawyer to ask, the skill points to the professional regulator for a referral service. That is the state bar in the US; the SRA or Bar Standards Board in England & Wales; the Law Society in Scotland, Northern Ireland, Ireland, Canada or Australia; or the equivalent in the user's jurisdiction.